**What a typical turn looks like on the wire in Managed Agents**

Running, then speaking, then idle: a typical server-sent events stream from a Claude Managed Agents session (beta header `managed-agents-2026-04-01`) follows that order. Every step arrives as a pair of lines, the first naming the kind of event and the second holding JSON with the type, an `sevt_`-prefixed `id` and a `processed_at` value. The opening step looks like this:

```
event: session.status_running
data: {"type":"session.status_running","id":"sevt_...","processed_at":"..."}
```

The names for the three steps are `session.status_running`, `agent.message` and `session.status_idle`, and the two lines are labelled `event:` and `data:`.